**Finding a session's working folder from a Claude Code hook**

A hook sometimes needs the folder a Claude Code session works from, for example its worktree, even after a shell command has run `cd` to go somewhere else. Version 2.1.359, released January 5, 2027, put that folder into the input that hooks receive, as a value unaffected by a shell `cd`. Hooks read it from `session_root_dir`.